"Building AI-native at enterprise scale: monday.com, Doctolib and Delivery Hero" is a session from Code with Claude London. It brought together three companies that the session description counts among Europe's fastest-scaling tech companies, and each of them made a different bet on Claude. The stated agenda had three parts: what the companies built, where it broke, and how they stay ahead of a model that changes every few months. A recording is offered on the session's page at claude.com.